**Q: I'm paying for Claude Max and want to stop. Am I locked in for some period, and can I cancel from whichever device is handy?**

There is no lock-in: a Claude Pro, Max, or Ultra subscription can be cancelled at any time. The device does matter, though. You cancel by following the steps for the platform where you originally signed up. The three cases are the web version of Claude (claude.ai) or Claude Desktop, Claude for iOS, and Claude for Android. If you bought Max through the iPhone app, for example, use the iOS cancellation steps, and if you bought it in a browser, use the web or desktop steps. Do it at least 24 hours before your next billing date to avoid another charge.